A failure-tolerance instruction tells a Claude Managed Agents (beta) agent how its workflow run should react when one of the run's agents breaks down. A workflow run is a program of many agents that the server executes in the background; Amazon Bedrock doesn't support the `multiagent_20261001` type that it requires. The sample wording for a contract review covers three points: survive the failure, record the gap, and report it at the end.

```text
One agent failing must not fail the run. If an agent fails to read a contract, list that contract as not covered. When the run ends, tell me which contracts weren't covered.
```